# Local, remote and Claude Tag: three kinds of transcript in the Compliance API compared

Session transcripts in the Claude Compliance API differ in where the session ran, how long the transcript lasts and who can end its life.

| | Local | Remote, other than Claude Tag | Claude Tag |
| --- | --- | --- | --- |
| Session runs | On a user's machine | In the cloud | In the cloud |
| Default period | 6 years; 30 days with HIPAA readiness enabled | None | None |
| Controlled by | Anthropic by default; the organization once it sets a finite custom conversation retention period | Users by default; also the organization's retention policy for sessions that Claude starts from a chat | The organization |

**Local transcripts run on a timer.** A finite custom period takes the place of the 6-year default, including when it is shorter. Extending it later does not bring back transcripts that have expired, so export whatever must be kept longer before expiry. If a legal-hold or audit horizon exceeds 6 years, copy local transcripts, and Activity Feed pages too, to your own archive as they are ingested.

**Claude Tag transcripts are tied to Slack.** They go away with their channel or workspace, through any of three actions:

- a channel is removed,
- a channel is deleted in Slack,
- a Slack workspace is disconnected.

After any of these, the Compliance API cannot return the transcripts. Organizations that must retain them export at ingestion time.

**Other remote transcripts sit mostly with users.** The absence of a default period does not promise that a transcript will be retrievable later, because the API cannot return one that has been deleted.